The first attempt was to pass a path string. A developer writing a Go utility for an amateur astronomy club wants Claude to work with an observing log saved on disk, and putting `"./observing_log.txt"` straight into the upload parameters doesn't match the expected type.

For a Files API upload in the Claude API Go SDK, the `File` field of `anthropic.FileUploadParams` takes an `io.Reader`, Go's interface for anything that bytes can be read from. A file opened with `os.Open` qualifies. Defer its `Close`, and wrap it in `anthropic.File()` so that the multipart encoding gets a filename and content type:

```go
f, _ := os.Open("./observing_log.txt")
defer f.Close()

meta, err := client.Files.Upload(ctx, anthropic.FileUploadParams{
    File: anthropic.File(f, "observing_log.txt", "text/plain"),
})
```

With SDK 1.65.0 or later, `client.Files` needs no beta header.